Developers on the Claude API, on Claude Platform on AWS, or on Claude Models on Google Cloud (Anthropic managed) can all give an agent session a target result and have the agent revise until it is reached. On each of those platforms the capability is in beta. It is the outcomes feature of Claude Managed Agents, and it falls under the beta header `managed-agents-2026-04-01`.